During a rollback, the solo developer of a board-game rules assistant added `CMA_SANDBOX_WORKSPACE_KEEP=0` to `.env`, a line that hadn't existed before. He runs self-hosted Claude Managed Agents on Docker Compose, has since upgraded beyond 0.17.x, never restored a backup, and wants stale session files deleted on schedule again.

That setting governs idle cleanup, which removes `/workspace` files from sessions idle for a set time. Since he added the line himself, he deletes it from the running release's `.env`; the default limit is 7 days. An operator who had changed an existing value would set it back to the one written down.

He copies the files he wants to keep beforehand, as sessions past the limit can lose them within minutes. He also waits until no session is running, because the command that applies the change stops running sandboxes. In that release's Compose directory:

```bash
docker compose up --build -d
```